Which page you open to change how Claude works in Slack depends on what you are changing, because Claude Tag spreads its settings across claude.ai by type. For access or behavior, go to the admin page. To cap spending, use the usage page. To edit one channel's instructions, follow the **Configure** link from inside Slack. To choose tools for your DMs or your own channel tasks, manage your personal connectors. Anyone looking for Claude Managed Agents options will not find them among the Claude Tag settings, since that product is configured separately on the Claude Platform.